Sessions in Claude Managed Agents are stateful resources. A session's transcript is kept until you delete it, and this is equally true of a session that uses async tools, the beta feature that lets the agent respond to messages while its tool calls run. Async tools are not eligible for zero data retention (ZDR), with an exception for self-hosted Managed Agents under Legacy ZDR.